A freelance developer looks after chat features for several small clients, including a bakery, a bike shop and a dance school. Each feature was built in a different year on a different Claude model. She wants one to-do list that moves them all to Claude Sonnet 5.6.

A single list won't work, because the Messages API migration checklist depends on the starting model. It has seven versions: Claude Sonnet 5.5, Claude Sonnet 5, Claude Sonnet 4.6, Claude Sonnet 4.5, Claude Sonnet 4, Claude Haiku 5.5 and Claude Haiku 4.5. Claude Sonnet 5.5 has the shortest path, and the other six need more work. A Sonnet model older than Claude Sonnet 4 follows the Claude Sonnet 4 steps.

She notes each client's current model and follows that model's list. The final step is the same for all seven: test in a development environment before switching production traffic.